A build-team lead wants to declare a webhook problem finished. Merges are going through again, and she asks whether that is enough evidence. The fictional test-fixture incident INC-2044 in Anthropic's oncall-kit GitHub repository answers no, and records the lesson as "a healthy proxy proves only the path it measures".

A proxy here is a signal watched in place of the real symptom. In INC-2044 the proxy was merge health, while the actual symptom was webhook delivery. The two run on different paths, so merges stayed fine the whole time while delivery degraded separately. The incident was cleared on merge health at 12:05 and was back at 16:20. Kai Chen, a character in the thread, notes that "merges flowing" never proved delivery was healthy. For the lead, webhook delivery itself is the thing to check before closing.